**Worked example: Google Cloud Secret Manager for a server on a host**

Priya runs a self-hosted Claude Managed Agents server directly on a host, and her team already uses Google Cloud Secret Manager. Her agents authenticate to MCP servers with vault credentials. With no extra settings, the server would keep the secrets of those credentials in its own database. She wants them in Secret Manager, so she adds a `secret_store` section to the settings file:

```yaml
secret_store:
  type: gcp_secret_manager
  project: my-project
  prefix: cma-server-prod--
```

The `project` value is the project ID. The project number doesn't belong in this field. The `prefix` is a name prefix that she reserves for the server. The secret of each new vault credential is written to Secret Manager under that prefix, and the database row holds only a reference.

Permissions come next. The server should have a single identity that is confined to the prefix. The release archive's `iam/` directory has one file for each secret manager, and the Google Cloud file is `gcp-secret-manager-role.yaml`. Priya opens it and runs the commands written in its comments. The server authenticates to Google Cloud for secrets in the same way that it does for inference.

Before she starts the server for the first time, she checks the setup on the same host, with the server's environment:

```bash
./cma-server validate-store -config /etc/cma-server/config.yaml
```

The command doesn't start the server. It creates a test secret under `cma-server-prod--`, reads it, and deletes it. The output ends with a line that says `pass`, and the exit code is `0`. Priya adds a line to her runbook to run the command again after any policy change.